**Questions and answers: matching records in the invoice-chase skill**

The invoice-chase skill, from Anthropic's Small Business plugin, compares an owner's ledger with payment processors and storefronts, and it specifies which keys Claude should rely on.

*Which key links a recent payment to a ledger customer?*
Email, wherever both the ledger and the processor or storefront expose one. The skill notes that the two records for one person routinely differ in name form, which makes email the stable key.

*What happens when an email is missing?*
Claude matches by name and marks the row "name match only — verify" in the table.

*Can an Airwallex invoice be matched by its number?*
No. Airwallex assigns its own `number`, shaped like `INV-XXXX-0002`, and it corresponds to nothing in the ledger. If the invoice was created with the ledger invoice number in `metadata`, that value is the key. If not, the match uses customer, amount and due date, with `retrieve_billing_customer` on `billing_customer_id` supplying the name and email.

*Where do those Airwallex fields come from?*
They come from `list_billing_invoices` with `status: FINALIZED` and `payment_status: UNPAID`. Rows include `billing_customer_id`, `amount_due`, `currency`, `due_at`, `days_until_due` and `hosted_url`, the pay page.

*Why filter on both status and payment status?*
An Airwallex invoice that is `VOIDED` still reports `UNPAID`, and the status filter is what removes it.

*How is a recent Airwallex payment detected?*
The invoice's own `payment_status` is the check, done in one list call without a date window. When it reads `PAID` and the ledger still carries the balance, the invoice is flagged "possibly paid — verify."